Jane asked for more room to spend on Claude, and her workspace administrator raised her cap by script. Days later her request still shows as `pending` in the queue, and the administrator suspects a bug.

This is expected behavior in the Claude Enterprise Admin API (public beta, for Enterprise organizations with usage credits enabled). Setting a limit directly with `POST /v1/organizations/spend_limits` does not transition a member's pending spend limit increase request, which is the member-submitted ask for a higher limit. The approve endpoint resolves it, writing the per-user limit and marking the request `approved`:

```bash
curl -X POST "https://api.anthropic.com/v1/organizations/spend_limit_increase_requests/slir_01AbCdEfGhIjKlMnOpQrSt/approve" \
  -H "x-api-key: $ANTHROPIC_ADMIN_KEY" \
  -H "content-type: application/json" \
  -d '{"amount": "75000"}'
```

Both endpoints need the `write:spend_limits` scope. When a member has a request waiting, the script should call approve instead of setting the limit directly.